A firm using Anthropic's financial services plugins may want Claude to know the branded layouts it uses in PowerPoint. The plugins are intended to be adapted to each firm's workflows, and slide branding is among the things that can be taught. The command that teaches Claude those branded PowerPoint layouts is `/ppt-template`.